**`INVALID_PURPOSE` on a first updated device: reissuing the certificate**

`INVALID_PURPOSE` on a trial device confirms that a private certificate must be replaced for Claude Desktop 19.28495.1 or later on 3P (third-party inference). The trial is called for when this command, run on a single private root or intermediate certificate, doesn't show `CA:TRUE` or shows an extended key usage without `TLS Web Server Authentication`:

```bash
openssl x509 -in corp-ca.pem -noout -text
```

Update one device first. If sessions there fail with that error, install a reissued certificate everywhere the old one is, on devices and on the proxy or gateway, and then remove the old copies.